# Comparison: Data Tools and Feedback Tools in the Nansen Plugin

The Nansen plugin appears in the Claude marketplace (claude.com/marketplace/plugins/nansen), where it is presented as crypto and blockchain analytics for tokens, wallets and Smart Money across Ethereum, Solana, Base, Hyperliquid and more. Smart Money is a group of market participants that Nansen tracks. A user signs in with a Nansen account, and the plugin offers 16 tools in two groups that come with different terms.

| | Data tools | Feedback tools |
|---|---|---|
| Number | 13 | 3 |
| Cost | Use Nansen API credits | Free |
| Stated limit | Read-only | Cannot trade or move funds |

**The 13 data tools, sorted here by how their names begin**

- Three start with `address_`: `address_counterparties`, `address_portfolio` and `address_related_addresses`.
- Seven start with `token_`: `token_current_top_holders`, `token_discovery_screener`, `token_info`, `token_ohlcv`, `token_quant_scores`, `token_recent_flows_summary` and `token_who_bought_sold`.
- Three have other prefixes: `general_search`, `smart_traders_and_funds_token_balances` and `wallet_pnl_summary`.

**The three feedback tools**

- `get_feedback_preferences`
- `get_feedback`
- `submit_feedback`

Cost is the practical difference between the groups. A session in which Claude calls `token_info` or `wallet_pnl_summary` uses Nansen API credits, because both are data tools. A call to `submit_feedback` is free, as are calls to the other two feedback tools.

The listing words the limits of each group separately. It calls the data tools read-only, and it says of the feedback tools that they cannot trade or move funds.